For an online shop's product tagging job, a developer wants bare labels with no reasoning step, so his PHP code tells Claude Opus 5.6 to switch reasoning off. The call returns a 400. He lowers the effort setting and gets the same error, then tries a small reasoning allowance and fails again.

On Claude Opus 5.6, Claude Sonnet 5.6 and Claude Opus 5.5, extended thinking is always on. Sending `['type' => 'disabled']` returns a 400 at every effort level, and a thinking budget returns a 400 too. In the Anthropic PHP SDK he should omit `thinking:` or send `['type' => 'adaptive']`, which is equivalent:

```php
$message = $client->messages->create(
    model: 'claude-opus-5-6',
    maxTokens: 16000,
    messages: [['role' => 'user', 'content' => $productDescription]],
);
```

To influence how deeply these models think, he uses the effort setting in the `outputConfig:` argument.